One request can hold a browser use or computer use toolset entry and also stream input unbuffered for your own tools, provided the streaming is enabled on the tools and not through a header. Set `eager_input_streaming` on the user-defined tools that need fine-grained tool streaming. Leave out the beta header `fine-grained-tool-streaming-2025-05-14`, because the Claude API rejects a request that sends it together with either kind of toolset entry.